The session `status` field (`Status` in the C# and Go SDKs) isn't always a string on a self-hosted Claude Managed Agents server. An agent there can be paused, and for as long as the pause lasts, the `status` of that agent's open sessions is an object. Client code has to accept both forms. The pause also blocks activity: new sessions, messages, and tool confirmations each return a `400` error.